Appending versus replacing is the difference to remember when a single Claude request needs an extra interceptor. Anthropic SDKs other than C# append: the request's middleware goes after the client's, so the client's code touches the outgoing request earlier and the response later. The C# SDK replaces: you provide a complete new list of handlers (its term for middleware) for that request, and they execute in list order. To have a client's logger wrap a one-off timer in C#, put the logging handler in the new list ahead of the timing handler.